The claude.ai import in Claude Desktop on 3P (Claude Desktop on a third-party provider) makes a one-time copy of a user's history from Claude Enterprise. It doesn't stay in sync with claude.ai, but running it again picks up newer chats without creating duplicates. Users should rerun it on the cutoff date, which is the last day they can access work in claude.ai and is set by the organization. Anything the import doesn't cover should be moved by hand before that date.